**MCP tunnel OAuth setup: the order of steps**

OAuth setup for an MCP tunnel in Claude Enterprise runs in this sequence:

1. Register your own OAuth client, if the authorization server requires one.
2. Pick a method: Tunnel OAuth configuration (a connector setting holds the URLs) or split metadata (the metadata documents list one hostname for browsers and a tunnel hostname for Claude).
3. Add a tunnel route to the authorization server. Both methods depend on it.
4. Apply the change to the running tunnel stack.
5. Complete the method that you picked, and only that one.